**Listener capabilities that are only proposed in the email-agent demo**

Having one listener trigger another, defining custom event types, or rate limiting high-frequency events are ideas for later in the email-agent demo of anthropics/claude-agent-sdk-demos, whose listeners are TypeScript scripts that react to email or time events. The same status applies to listener categories, execution history and logs, a testing or simulation mode, analytics, a user-level management UI, templates or a marketplace, and multi-condition AND/OR filters. The Claude Agent SDK demo's listener design files all ten under future enhancements.